**Q: I heard Claude for Teachers follows a privacy standard from the American Federation of Teachers. Did I hear that correctly?**

You did, by Anthropic's account. Anthropic says Claude for Teachers, its free offering for US K-12 educators and districts, is "Informed by the AFT Gold Standard," where AFT stands for the American Federation of Teachers. It describes the product as built to the privacy standard that the American Federation of Teachers set for student data protection. Anthropic lists this alongside two other student data commitments: model training is off by default for every verified educator account, and educator accounts include FERPA-aligned terms.